**Troubleshooting: orchestrator-workers outputs contradict each other or the brief**

*Applies to:* Python code based on the Claude Cookbook orchestrator-workers tutorial of December 19, 2024, in which an orchestrator LLM defines subtasks and worker LLMs complete them one at a time.

**Symptom.** The variations disagree on basic product facts, or one of them ignores a feature you passed in `context`.

**Where it appeared.** The tutorial's own sample run, a description for an eco-friendly water bottle, showed both problems. The technical-specifications and benefit-practical workers described 18/8 stainless steel. The lifestyle-emotional worker, whose output was a second-person story about values, identity and joining a movement instead of a spec sheet, said the bottle was crafted from 100% recycled ocean-bound plastic. That claim also clashed with the brief, where `key_features` included "plastic-free". The technical version broke the same requirement with a cap of recycled polypropylene.

**Check 1: look for placeholders.** The example's two templates use `{task}` for the orchestrator and `{original_task}`, `{task_type}` and `{task_description}` for workers. A `{key_features}` or `{target_audience}` placeholder appears in neither. Confirm that your own templates have a slot for each context value the copy must respect.

**Check 2: look for a reconciling step.** The `process` method ends by handing back the collected results unchanged:

```python
return {
    "analysis": analysis,
    "worker_results": worker_results,
}
```

No call compares or merges the entries in `worker_results`, so conflicting materials sit next to each other in the output. The built-in validation only catches an empty worker response, which it replaces with an error string; it does not compare content between workers. A synthesis phase, in which an LLM combines worker outputs, is one of the enhancements the tutorial suggests adding.